Browser automation works without setup in a `cloud` sandbox of Claude Managed Agents (beta), even though a search of `PATH` will not turn up Chromium. The browser lives at `/opt/pw-browsers/chromium`, and the library that drives it is Playwright, available to Node.js and to Python through `python3`. The packages know where to look because the sandbox defines an environment variable with this name and value:

```
PLAYWRIGHT_BROWSERS_PATH=/opt/pw-browsers
```